**How to set up an outbox mock for Slack or email with launch-your-agent**

The outbox mock is how Anthropic's launch-your-agent skill for Claude Code lets an agent on Claude Managed Agents stand in for a connector that isn't wired yet. The agent saves each action it would have taken as a file.

1. Add one line to the system prompt, where X stands for whatever the agent can't yet send or post: "You cannot send/post X directly yet. For each action you would take, write the exact payload to the outbox instead."

2. Have the agent write each would-be action as a JSON file at `/mnt/session/outputs/outbox/<seq>-<action>.json`, in the payload shape that the real call would take.

3. Pick the payload shape from the skill's templates. `slack.post_message` requires `channel` and `text`, and `thread_ts` is optional:

```jsonc
// slack.post_message
{"type":"object","required":["channel","text"],"properties":{
  "channel":{"type":"string","description":"Channel name or ID"},
  "text":{"type":"string","description":"Message body (markdown)"},
  "thread_ts":{"type":"string","description":"Optional thread to reply in"}}}
```

   For mail, `email.create_draft` and `email.send` share one template. It requires `to`, `subject` and `body_markdown`, and it allows `cc` and `attachments`, the latter given as paths under `/mnt/session/outputs/`.

4. Add a criterion to the grading rubric that every outbox payload is complete and matches the schema.

5. Let the founder review the folder, which reads like a queue of "what it would have done."

To go real in v1, the next version, add the MCP server to `mcp_servers`, add a vault credential and an `always_ask` gate, and remove the outbox instruction. The skill states that the payloads the agent already produces map 1:1 onto the real tool's arguments.